Priya, a fund administrator, heard from a colleague about a new kind of export and asks for it by a name that appears in no list she has seen. The `tres-report-create` skill in the TRES Finance plugin for Claude Code carries its own table of reports, but it does not treat that table as final. TRES Finance's GraphQL API can list the available report types:

```graphql
query { availableReportTypes { name exportType entitiesType llmDescription } }
```

The skill treats `availableReportTypes` as authoritative because an organization's report catalog evolves. It tells Claude to run this query when unsure how a user's wording maps to a report. If Priya's report is missing from the skill's table, Claude is told to derive it from the GraphQL schema (the skill's Step 1b) rather than guess at its parameters.